**Q: I've been designing my Zoom Contact Center integration on the basis that each state change sends exactly one event. That's safe to rely on, isn't it?**

No. The Contact Center reference in the Zoom plugin, a partner-built Claude plugin in Anthropic's knowledge-work-plugins repository, advises adding reconciliation logic instead of assuming that every state transition emits one event. The advice is part of its answer pattern for "Event Gaps and State-Change Confusion", which responds to developers who report that `contact_center.user_status_changed` or engagement events appear missing, or that a documented event name does not fire as expected in a given lifecycle.